A shared gateway or caching proxy sitting in front of a Model Context Protocol (MCP) server MAY store a result and serve it across authorization contexts when the response contains nothing user-specific. Clients get the same permission. In the 2026-07-28 schema, a server signals this case on cacheable results like `ReadResourceResult` and `ListResourceTemplatesResult` by setting the `cacheScope` field to `"public"`.